**Attributing local sessions without a user filter**

Local sessions in the Claude Compliance API cannot be filtered by user in the request. To find whose session is whose, read `user.id` on each session object. Other queries can filter up front: remote sessions and chats and messages accept `user_ids[]`, and the Activity Feed accepts `actor_ids[]`. The values for those filters, such as `user_01WxYzAbCdEfGhJkMnPqRsTu`, are the `user_...` IDs from the List organization users endpoint.